Ingrid wrote a small unit-conversion function for her lab's Python application. To let Claude use it, she planned to wrap it in a second program that would have to be launched and kept running next to the first.

A custom tool in the Claude Agent SDK for Python removes that second program. It is a Python function offered to Claude, for Claude to invoke as needed. Custom tools are implemented as in-process SDK MCP servers, which run directly within the Python application and so eliminate the separate processes that regular MCP servers require. For Ingrid this means no subprocess to manage, a single Python process to deploy, and all code running in one place when she debugs.

She uses `ClaudeSDKClient` for this, since that class, unlike `query()`, enables custom tools. The function is marked with the `@tool` decorator and placed in a server made with `create_sdk_mcp_server`.